A vault holds secrets for Claude Managed Agents (beta) as one of three credential types: `mcp_oauth`, `static_bearer` or `environment_variable`. The last of these is meant for non-MCP APIs and for CLIs that need a secret, and its value is substituted at egress. It does not suit every setup. Self-hosted sandboxes are one case where it doesn't fit, and there a custom tool keeps the secret on the host side.